**Prompts as a versioned server-side resource in Managed Agents**

Managed Agents stores an agent's system prompt as a versioned resource on the server. This lets a team evaluate and promote prompts independently of application code, either through update runs or by changing the version number in config. The mechanics come down to four steps. Create makes the agent at version 1, update produces a new version, pin ties sessions to an exact version, and re-pin moves callers to a different one.